**Hardening steps for a specific MCP host or cloud platform**

Instructions that walk through configuring one host application or one cloud platform count as that product's documentation, not as work on the Model Context Protocol (MCP) itself. For this reason, product-specific hardening guides are not something the MCP Security Interest Group takes on. A further exclusion comes from the MCP Antitrust Policy: business information that is non-public or competitively sensitive is likewise out of scope for the Security IG.